A maintenance planner and a plant accountant disagree. He cares about the machine that stops twenty times a shift; she cares about the single long stoppage and what it cost.

The dashboard from the morning-plant-pulse skill in Anthropic's Claude for Manufacturing plugin serves both of them, because its Today panel ranks downtime twice: by minutes and by frequency. The share of downtime under `Other` is never placed in either ranking. It is stated as a finding of its own.

The priced losses section comes next and is the one the accountant will check. It names the rate source used for the pricing, so she knows where the rates came from. It also lists every quantity that was left unpriced, each with the reason it has no price.